**Where a plugin's README, license, and name get checked**

To learn whether a plugin meets the README, license, and name requirements of Anthropic's directory, you need the developer portal rather than your terminal. Those are the directory's own checks, and the local Claude Code command `claude plugin validate` leaves them out because its scope is syntax and schema errors. The full set of validation checks runs from the **Validate** button at claude.ai/directory/manage.